Two people at a museum audio-guide vendor need the web dashboard for Claude Platform on AWS, the Claude API operated by Anthropic through AWS. The engineering manager changes settings. An intern only checks how close the narration generator is to its limits and what it costs.

The Claude Console offers two roles that match this split. **Admin** grants access to all Console pages and settings available for Claude Platform on AWS, which suits the manager. **Developer** grants read access to usage, cost, and rate limit information, which covers the intern. The role is selected in the AWS Console at sign-in.

The role is not the only control. On pages such as **Workspaces**, **Agents**, and **Credential vaults**, what either role can view and manage depends on the IAM policies of the principal (the AWS identity that signed in). Even the manager needs suitable policies there.